A law firm's search indexer stores chat and file IDs from Claude's Compliance API and fetches the content later. Some IDs that worked last month now return a 404 with a message that names the resource, such as one beginning `Chat conversation not found:`, and the indexer keeps retrying them.

A 404 whose message names a resource or a resource type means the ID in the path does not exist or was already deleted. Compliance API deletes are permanent, so on a previously known ID the content is usually gone: a Compliance API delete call or a retention policy removed it. For a file or artifact, a user might instead have deleted its chat in claude.ai.

The indexer should remove such IDs from its queue. Exceptions exist, including files and projects in the new projects experience, where a 404 does not prove deletion.